**`null` and `[]` in a Bundle repository update**

`null` and an empty list both clear a Claude Tag Bundle's repository list when they appear in the JSON body of Update Bundle Repositories (Claude Tag API, beta, Claude Enterprise organizations only). From a client, send that client's empty list:

| Client | Value |
| --- | --- |
| Go | `[]string{}` |
| Java | `List.of()` |
| CLI, write access list | `--repository '[]'` |
| CLI, read-only list | `--read-only-repository '[]'` |
| Other clients | `[]` |

A cleared list doesn't end access that a removal leaves, such as write access from another Bundle or content that a running session copied.